**Q: Stream's open on `$stream`. Now what reads it? I only want the agent's words on screen. (`ant` CLI, Claude Managed Agents.)**

Read one line at a time from the descriptor and branch on the event type with `jq`. This assumes the stream was opened with a transform that exposes a `text` field:

```sh
exec {stream}< <(ant beta:sessions:events stream --session-id "$SID" \
  --transform '{type,text:content.#(type=="text").text,err:error.message}' --format jsonl)
# sleep 1, then send the kickoff message

while IFS= read -r -u "$stream" event; do
  case $(jq -r .type <<<"$event") in
    session.status_idle|session.status_terminated) break ;;
    agent.message) jq -r '.text // empty' <<<"$event" ;;
  esac
done
```

Each pass puts one JSON line in `$event`. The `agent.message` branch prints the reply, and `// empty` prints nothing when the event has no text. The loop requires `ant` 2.14.1 or later and `jq`.